An observability engineer at an energy company has spent a day debugging. His log server is public, listens on port 443, and has a valid `https://` hostname, and the firewall admits Anthropic's addresses. Still, no activity from Cowork sessions in the cloud comes through. A colleague then mentions that the organization manages its own encryption keys on Claude Enterprise.

That setup explains the silence. With customer-managed encryption keys (CMEK), Cowork sessions that run in the cloud send no monitoring events. Cowork monitoring is the OpenTelemetry export configured in **Organization settings > Data and privacy**, and no change to the **OTLP endpoint**, port, or firewall will produce cloud-session events while CMEK applies. He stops adjusting the collector and notes on the dashboard that cloud sessions are not included in its numbers.